Consider an MCP tunnel in Claude Enterprise that is switching certificate options. The new install's certificate authority (CA) isn't on the tunnel yet, a different install uses the tunnel's second CA, and only added hosts share the CA of the install being replaced. All three conditions are met, so this is the case for removing the first install early, ahead of setting up the second. Had the new install's CA already been on the tunnel, early removal would be skipped.